Marta runs operations at a logistics firm and is packaging a plugin that must reach two outside tools: a small program on her own machine and a service hosted elsewhere. She wonders where those connections are declared. The create-cowork-plugin skill in Anthropic's knowledge-work-plugins repository says a Cowork plugin's MCP servers are configured in a JSON file named `.mcp.json` at the plugin root. Each server is listed by name under an `mcpServers` key:

```json
{
  "mcpServers": {
    "asana": {
      "type": "sse",
      "url": "https://mcp.asana.com/sse"
    }
  }
}
```

A server can be one of three types. The stdio type is a local process, which fits her program. The SSE type is a remote server using the server-sent events transport, and the HTTP type is a remote server using the streamable HTTP transport. Her hosted service would be declared as SSE or HTTP.